A genealogy research agent unlocks new archive tools whenever a background process finds a matching collection. Its event handler appends the tool change immediately, whatever the last message in the history happens to be. Sometimes that last message is an assistant turn that is paused.

That position is not allowed on the Claude API. Tool changes under the beta `inline-tools-2026-09-15` travel in appended `role: "system"` messages holding `tool_addition` or `tool_removal` blocks, and they follow the same placement rules as under `mid-conversation-tool-changes-2026-07-01`. One of those rules is that a tool change cannot come directly after a paused assistant turn. Defining the tool by value does not relax it.

The handler should check the end of the history first. If the assistant turn there is paused, it holds the change and appends the system message at a later point.